When an integration needs the recordings that belong to a single Zoom meeting rather than all of a user's recordings, it addresses the meeting by its ID. According to the REST API recordings reference in the Zoom plugin for Claude, part of the anthropics/knowledge-work-plugins GitHub repository, the call for this is the meeting recordings endpoint:

```bash
GET /meetings/{meetingId}/recordings
```